A systems administrator is scheduling a job that dumps repair tickets to a file. Before saving it, he needs four answers: what format, what filename, which folder and what time.

Anthropic's Claude for Manufacturing plugin settles each one in its maintenance export specification, used when the plant's CMMS (maintenance system) has no live connector.

The format is CSV in UTF-8, comma-delimited, with a header row and quoted text fields. The filename carries the day of export:

```
cmms_maintenance_<YYYY-MM-DD>.csv
```

The file lands in the plant's export folder, beside the files from the MES (the production system). It runs nightly and should arrive by 02:00 local time, or it can follow whatever cadence the MES files already use. These details are written out so that IT can implement the export without a follow-up call.